**Racing the direct response against task polling in MCP pseudocode**

Two paths can deliver the result of a task-augmented Model Context Protocol request: the direct response and polling. One sketch runs both and takes the first success, or a failure if all fail. Polling waits until `notifications/tasks/created` arrives for the task ID.

```typescript
return Promise.any([
  result, // Blocks for result
  (async () => {
    await this.protocol.waitForTask(this.taskId);
    return await taskHandler(this.taskId);
  })(),
]);
```

The race is skipped, and only the direct result awaited, when the `onTaskStatus` listener or the task ID is missing. This is the `result()` method of `PendingRequest` in SEP-1686 (2025-10-20), non-normative TypeScript-style pseudocode for the v1 SDKs and the experimental `2025-11-25` tasks feature.